If Claude Fable 5.2 declines a request on policy grounds, the Claude API can hand that identical request to another model without a second call from the application. Nothing of the kind happens automatically: the behavior is opt-in, and a request that has not opted in ends at the refusal. Opting in means adding the beta `fallbacks` parameter, for example `fallbacks: [{ model: "claude-opus-4-8" }]`, to the `claude-fable-5-2` request along with a beta such as `server-side-fallback-2026-07-01`. It cannot be used in the Batches API or on Amazon Bedrock, Vertex AI or Microsoft Foundry.